**Three teams at my company are about to build on Claude Managed Agents.** *Does each team get its own request allowance? And is the allowance counted in tokens?*

The endpoint limits are shared, and they count requests. Claude Managed Agents (beta) rate-limits its endpoints for each organization, so three teams working in one organization draw on the same allowance. The unit is requests per minute, and there are two separate limits, chosen by the kind of operation. Create endpoints, such as those for agents, sessions and environments, allow 300 requests per minute. Read endpoints, such as retrieve, list and stream, allow 1,200 requests per minute. Add up the three teams' traffic for each kind when you plan. Organization-level spend limits and usage-tier rate limits also apply.